A comparison of Claude models "at their defaults" is not always a comparison at one setting. Put Claude Opus 5.5 beside Claude Sonnet 5.5 that way, and the Opus model is working at `medium` while the Sonnet model is working at `high`. Add Claude Fable 5.2 on the Messages API, and it too works at `high`. The setting behind these values is effort, which trades cost for intelligence and has a default that varies by model.